# Pre-launch checklist: Claude API agents that edit code or drive an interface

Go through the group that matches your agent's `tools` array before release.

## Coding agent

```json
{
  "tools": [
    { "type": "text_editor_20250728", "name": "str_replace_based_edit_tool" },
    { "type": "bash_20250124", "name": "bash" }
  ]
}
```

- Check the editor's two strings separately. Its `type` is `text_editor_20250728`, while its `name` is `str_replace_based_edit_tool`.
- Confirm that both tools are present. The editor reads and changes files, and bash runs tests and builds. The loop of inspecting, editing, testing and repeating draws on each.
- Identify the code that decides what the agent may touch. Both tools are client-executed, meaning your application runs them and controls the accessible files and commands.
- If the agent will operate on untrusted code, verify that it has a constrained working directory and a command allowlist.

## Desktop agent

```json
{
  "tools": [{ "type": "computer_toolset_20260801" }]
}
```

- Leave out `name`, because the computer use toolset entry takes none.
- Leave out display dimensions too. Coordinates are given in the pixel space of whatever screenshots your application returns.
- List any actions the agent should not have, and switch them off through the entry's `configs` field.

## Browser agent

```json
{
  "tools": [{ "type": "browser_toolset_20260801" }]
}
```

- Omit `name` here as well, since the browser use toolset follows the same rule.
- Review the member tools, the individual page-aware operations inside the toolset. They include `read_page`, `find`, `form_input` and `get_page_text`.
- Disable any member tool you do not want through the entry's `configs` field.

Each snippet shows the `tools` array alone, not a full request.